Claude Skills are folders of instructions, scripts and resources that Claude loads dynamically for specialized tasks. They are best for repeatable workflows, multi-step tasks and consistent methodology. A quarterly variance analysis or a brand voice review process can be codified as a custom Skill so that Claude follows the same steps every time. In the Claude apps, Skills are available on all plans and require Code execution and file creation to be enabled.